# Review Notes: A Runbook for Connecting an EFS Bucket Through the Admin API

A teammate drafted this runbook for the step in which our company connects its own bucket in order to offer Enterprise Frontier Safeguards (EFS) to customers on Claude Platform.

```text
Draft runbook
A. Authenticate with the credential we use for onboarding calls.
B. Register the bucket, including a user profile ID.
C. Create our customer-managed key, validate it, and attach it.
D. Confirm the bucket can receive Transcripts.
```

**Line A needs a different credential.** Connecting the bucket and creating the workspace both follow the Admin API steps for customer-owned storage. Use the credential described for authenticating those requests. The one for onboarding calls is the wrong choice here.

**Line B should drop the ID.** When registering the company's own bucket in this step, send no user profile ID.

**Line C goes too far.** In the bucket step, the key is created and validated, and the work stops before the attach step. A customer-managed key is optional, so the line applies only if we use one.

**Line D is incomplete.** The bucket should be able to receive Safety Cases in addition to Transcripts, which are readable copies of prompts and responses. Lacking such a bucket, we would get no Safety Cases for requests that carry a user profile ID.

```text
Revised runbook
A. Authenticate with the credential for the customer-owned storage Admin API steps.
B. Register the bucket with no user profile ID.
C. If using a key: create and validate it, then stop before attaching.
D. Confirm the bucket can receive Transcripts and Safety Cases.
```